**Q: We run both Claude Opus 4.6 and Claude Opus 4.7 behind one wrapper that always sets `speed: "fast"`. Why does only one of them fail?**

The two models treat that setting differently. Fast mode was removed for Claude Opus 4.7 on July 24, 2026, and from then a `claude-opus-4-7` request carrying `speed: "fast"` returned an error. Claude Opus 4.6 falls back to standard speed in that situation, while Claude Opus 4.7 does not.

You have two fixes. If standard speed is acceptable, have the wrapper stop sending `speed: "fast"` for Claude Opus 4.7, which stayed available at standard speed after the change. If fast mode is what you need, the migration targets named at the time were Claude Opus 5 and Claude Opus 4.8.